**Q: First-year here! If I install Claude's Law Student plugin, it'll just hand me the answers when I drill, right?**

It won't. Anthropic describes the Law Student plugin for Claude as "Socratic drilling that won't give you the answer, because the point is learning." Socratic drilling means practice through questions. The plugin covers four kinds of study work: case briefing, outlining, IRAC grading, and bar prep with jurisdiction distinctions. IRAC stands for issue, rule, application, and conclusion, a structure for legal analysis. Law Student is one of the twelve plugins in Anthropic's Claude for the legal industry guide.